**`ANTHROPIC_BEDROCK_REGION`: set it, clear the rivals, verify**

`ANTHROPIC_BEDROCK_REGION`, like the `--bedrock-region` flag, directs the latest version of the `ant` CLI to Amazon Bedrock's `bedrock-runtime` endpoint. Several settings outrank it and can redirect the request, so leave these unset:

- `ANTHROPIC_API_KEY` and `ANTHROPIC_AUTH_TOKEN`
- an `ant` profile chosen with `--profile` or `ANTHROPIC_PROFILE`
- Workload Identity Federation variables
- settings for other cloud platforms

Verify with the region set exactly as it will be for real requests:

```bash
ANTHROPIC_BEDROCK_REGION=us-west-2 ant auth status
```

The `Bedrock` row should be marked `(active)`.